**Q: What files do I end up with after data-context-extractor generates a skill?**

You get a folder named `[company]-data-analyst/`. The data-context-extractor skill in Anthropic's Data Analyst plugin (anthropics/knowledge-work-plugins) lays it out with SKILL.md at the top level and a `references/` folder beside it. Inside `references/`, `entities.md` holds entity definitions and relationships, and `metrics.md` holds KPI calculations. A `tables/` subfolder contains one Markdown file per data domain, named `[domain1].md`, `[domain2].md` and so on. The last file, `dashboards.json`, is a catalog of existing dashboards, and it is optional, so a generated skill may not include it.